A Claude Console organization does not give working access to the Claude API just by existing. Creating the organization is only part of the setup, because its account must also be funded with usage credits. Funding is a separate step in which you describe the organization and use case, enter payment details and pay. The API is ready to use once those credits have been purchased.